**Resuming paused workflow runs**

How you resume a paused dynamic workflow run in Claude Managed Agents (beta) depends on what paused it. After an interrupt, ask the agent to resume through a `user.message`, since adjusting the budget may not restart that run. After a budget pause, raise the session's budget or remove it. The session goes back to `running`, except where a call is pending on your client. Every budget-paused run, including one with no working thread, confirms the restart with `workflow_run.status_running`.